Suppose an MCP tunnel install in Claude Enterprise was working, you ran setup again, and an Owner now sees that setup added a new certificate authority (CA) to the tunnel. Setup keeps a CA that it finds in the `mcp-tunnel` Secret on Helm or in `data/` on Docker Compose, and a newly added one means that the stored CA was lost. The matching repair is called "Switch to a CA that setup added". For research preview tunnels, it holds only from release 3.0.0 onward.